The session event stream in Claude Managed Agents (beta) is how a developer interacts with a running session: sending events, streaming responses, and interrupting or redirecting the work. In a session with an outcome, meaning a target result graded against a rubric, the stream carries `agent.*` events that show progress and `span.outcome_evaluation_*` events that report the grader's loop. Sending `user.message` directs the agent's work, and `user.interrupt` pauses work on the current outcome.